**Compaction: at what token count did Anthropic trigger it, and what did it save?**

There were two settings, one per job, in Anthropic's triage measurement on Claude Sonnet 5 (August 19, 2026, three runs per setting). For the 20-issue job, compaction triggered at 50,000 input tokens. It ran only once, near the end of each run, and cost 7% less than the no-lever baseline of $0.42 USD a run. Anthropic treats a change under 10% as no change. For the long variant, the trigger was 80,000 input tokens, and the run cost 32% less than the baseline of $1.09 USD. "No lever" here means prompt caching and input trimming (image resizing and tool search) were on, with no context editing, compaction or prune added.